`/v1/organizations/telemetry_destinations` is the Claude Admin API path for an organization's OpenTelemetry destinations. Adding a destination, changing one, deleting one, and adding or removing a workspace that it covers are all sensitive actions. A Console Admin API key can perform none of these, even after an admin turns on the exception for API keys (**Allow API keys to perform sensitive actions**), since that key doesn't belong to a user or service account. Send these requests with an access token instead.